**`bedrock.WithLoadDefaultConfig` in the Go SDK**

`bedrock.WithLoadDefaultConfig` is the option that you pass to `anthropic.NewClient` to call Claude on Amazon Bedrock from Go, using the default AWS credential provider chain. It lives in the SDK's `bedrock` package. Requests go through `client.Messages.New` with `anthropic.MessageNewParams`. Claude Opus 4.6, used here, doesn't support API version `2026-10-21` on Bedrock, so install the SDK's last major version before it.

```go
import (
	"context"
	"fmt"

	"github.com/anthropics/anthropic-sdk-go"
	"github.com/anthropics/anthropic-sdk-go/bedrock"
)
// ...
	client := anthropic.NewClient(
		bedrock.WithLoadDefaultConfig(context.Background()),
	)

	message, err := client.Messages.New(context.Background(), anthropic.MessageNewParams{
		Model:     "global.anthropic.claude-opus-4-6-v1",
		MaxTokens: 256,
		Messages: []anthropic.MessageParam{
			anthropic.NewUserMessage(anthropic.NewTextBlock("Hello, world")),
		},
	})
	if err != nil {
		panic(err)
	}
	fmt.Println(message.Content)
```